**Q: We're on sHTTP and our setup has no SSE streams. How would the client ever learn that an MCP task is ready?**

It wouldn't hear from the server. SEP-1686, the Model Context Protocol tasks proposal created 2025-10-20, notes that when either the client or the server lacks SSE stream support on sHTTP, notifications cannot be delivered, and that includes `notifications/tasks/created`.

In that situation a client may proactively poll with `tasks/get`, the method for querying a task's state, using exponential backoff. The proposal attaches two warnings: this approach is nonstandard, and it may produce unnecessary polling attempts if the server doesn't support tasks. SEP-1686 is a historical record of the experimental tasks feature in the `2025-11-25` specification and does not reflect later changes.